**`bundle init` and `bundle add mcp` in a new Ruby MCP server project**

`bundle init` creates a Gemfile, and `bundle add mcp` adds the `mcp` gem, the Model Context Protocol (MCP) SDK for Ruby, as a dependency. Both commands run inside a fresh project directory, and the server file is created afterwards. On macOS or Linux, the full sequence for a weather server is:

```bash
mkdir weather
cd weather
bundle init
bundle add mcp
touch weather.rb
```

Windows PowerShell differs only in the last step, which becomes `new-item weather.rb`.